Listing a project's needs shows which AWS-related route to Claude suits it. When the list says that access should be controlled with AWS IAM, that billing should be AWS-native, and that the API should match Anthropic's first-party one in full (per-feature exceptions aside), the answer is Claude Platform on AWS, which Anthropic operates. When the list centers on the ecosystem of Amazon Bedrock, the partner-operated service, Bedrock is the answer. Because the services coexist, either option is open.